**Changing an existing federation issuer**

To modify a federation issuer that already exists, a Claude API caller sends a POST request with the issuer's ID at the end of the path. The request must be authorized by an `org:admin`-scoped OAuth access token, obtained from `ant auth login --scope org:admin` or a workload identity federation rule.

```
POST /v1/organizations/federation_issuers/{federation_issuer_id}
```

Including the ID separates this call from creation, which posts to `/v1/organizations/federation_issuers` with no ID. The operation is called Update Federation Issuer.